Installed MCP servers and Claude Code plugins can fail to connect on a user's machine, or they can be archived, deprecated, renamed, abandoned or down. Identifying which of a user's agent tools are in any of those states, and suggesting replacements, is the stated purpose of a skill in KitScout, a Claude Marketplace plugin. KitScout calls this skill check-my-stack.